# Decision guide: choosing how Claude reviews or reports on a GitHub repository

**You want reviews and no workflow file to look after.** Use Code Review, the product that reviews pull requests automatically without a workflow in your repository.

**You want reviews with your own prompt, model and triggers.** Write a Claude Code GitHub Action workflow that installs the `code-review` plugin and invokes its skill. Quick setup, started with `/install-github-app`, uses this same plugin in its review workflow. Two limits affect coverage:

* Public repositories get reviews only on pull requests from branches inside the repository, because GitHub keeps secrets away from runs that fork pull requests trigger.
* Claude does not review everything that fires the workflow. Drafts, closed pull requests, ones that Claude has already commented on, and ones that it considers not to need review (automated or trivial changes, for instance) are skipped.

**You want work done at a fixed time.** Combine a `schedule` trigger with a `prompt` input in the Claude Code GitHub Action:

```yaml
on:
  schedule:
    - cron: "0 9 * * *"
```

GitHub imposes two conditions. Scheduled workflows execute only from the default branch, and a public repository's schedule is disabled after 60 days without activity.

**You are deciding what to put in `prompt`.** Both plain text and skill invocations are valid. A sentence such as "Generate a summary of yesterday's commits and open issues" is plain text. An invocation such as `/skill-name` for a repository skill, or `/plugin-name:skill-name` for a plugin skill, runs that skill.